The only backend developer at a dog-grooming appointment app works almost entirely in a terminal. When the owner asks how much Claude the booking assistant used and what it cost, she would rather type a command than write a program.

The `ant` CLI, Anthropic's command-line tool, covers both questions through the Usage and Cost Analytics API, which is in beta:

```bash
ant beta:organization:analytics:usage list
ant beta:organization:analytics:cost list
```

The first command corresponds to the REST path `/v1/organizations/analytics/usage`, and the second to `/v1/organizations/analytics/cost`. Both belong to the Admin API, which manages the Anthropic organization and does not send messages. This analytics API serves Console organizations and Claude Enterprise organizations alike. It is separate from the Claude Enterprise Analytics API, and it is also distinct from the legacy reports at `GET /v1/organizations/usage_report/messages` and `GET /v1/organizations/cost_report`, which are still supported and are called with raw HTTP.